`aws-external-anthropic:AssumeConsole`, `aws-external-anthropic:RegisterKey`, `aws-external-anthropic:ListKeys`, and `aws-external-anthropic:GetKey` are IAM permissions used when setting up customer-managed encryption keys (CMEK) on Claude Platform on AWS. `AssumeConsole` covers signing in. `RegisterKey` covers adding a key. `ListKeys` and `GetKey` are both needed for viewing keys. All four belong on the IAM principal that you sign in with.